**Q: A colleague told me that when Anthropic's k12-check-for-understanding skill uses a subagent to test a math check, the subagent is deliberately kept away from the answer key. Is that true, and why would you do that?**

Your colleague is right. The skill, part of the anthropics/k12-teacher-skills repository, tells Claude that if a subagent is available, it should hand over only the student handout, with "no key, no guide, no context". The subagent is asked to answer each item and report every choice it can defend. The stated reason is that a fresh reader cannot rationalize toward the answer the author meant. The step is conditional and applies only when a subagent is available.